An engineer at a logistics startup, Dmitri, has to explain to his nontechnical cofounder where their planned agent does its thinking, where it does its work, and where the record of a run lives. He needs three plain words for a whiteboard.

According to the launch-your-agent skill, Anthropic's engineering blog frames the Claude Managed Agents architecture as brain / hands / session.

The brain is the model plus its harness, which covers the system prompt, the decision logic and the tool routing. The hands are the sandboxed execution environment. The session is the persistent event log of everything that happened.

Dmitri can sort his cofounder's questions into those three parts. How the agent chooses what to do is a brain question, where its work executes is a hands question, and what took place during Tuesday's run is answered by the session.